An online retailer writes flash-sale product blurbs with Claude Fable 5.2 and `speed: "fast"`. When a sale opens, request volume jumps, and some calls fail with `429`. The developer checks usage and finds it still below the limit, which seems contradictory.

Fast mode, the setting that gives up to 2.5x higher output tokens per second, can return `429` for two separate reasons:

- **Rate limit.** Fast mode has a dedicated rate limit, apart from standard rate limits. Going over it produces a `429` with a `retry-after` header that says when capacity is available.
- **Ramp limits.** Fast mode also has its own ramp limits. A sharp increase in fast mode usage can produce a `429` even while the organization is under its fast mode rate limit.

The sale's sudden spike matches the second cause, so having room left under the rate limit does not rule out the error.